Samir's Windows tutoring app tries to show each student's video the moment they enter the session. The tile stays empty, and the call returns error code 2.

The cause is timing. The Zoom plugin's Windows Video SDK reference (the plugin is partner-built, in anthropics/knowledge-work-plugins) marks this rule as critical: subscribe to a remote user's video in `onUserVideoStatusChanged`, not in `onUserJoin`. When a user joins, their video may not be ready yet, so calling `subscribeWithView` at that point causes Error 2, Internal_Error. Samir's code matches the wrong pattern:

```cpp
void onUserJoin(IZoomVideoSDKUserHelper* helper, IVideoSDKVector<IZoomVideoSDKUser*>* userList) {
    for (int i = 0; i < userList->GetCount(); i++) {
        IZoomVideoSDKUser* user = userList->GetItem(i);
        // ERROR: Video may not be ready yet!
        user->GetVideoCanvas()->subscribeWithView(hwnd, aspect, resolution);
    }
}
```

He should move the subscription into `onUserVideoStatusChanged` and make it only once the user's video is on.